**`toBuilder()` on environment-derived tracing options (Anthropic Java SDK)**

`toBuilder()`, called on the result of `OpenTelemetryOptions.fromEnv()`, yields a builder that starts with the OpenTelemetry options that `fromEnv()` read. An Anthropic Java SDK application changes what it needs on that builder and passes the built object to `.openTelemetry(...)` on the client builder. The options that were not touched are kept.

```java
var envOptions = OpenTelemetryOptions.fromEnv();
var client = AnthropicOkHttpClient.builder()
    .fromEnv()
    .openTelemetry(envOptions.toBuilder()
        .tracerProvider(tracerProvider)
        .build())
    .build();
```